The cookbook-audit style guide in anthropics/claude-cookbooks describes the core of a notebook as a set of sections, one for each feature or concept. Each of them "teaches through demonstration, not documentation," in the guide's words. It also names three things for authors to avoid when writing this material: feature dumps, over-explaining the obvious, and code without context.